**Q: I heard a social worker using Binti can upload a recording from the car after a home visit and have a draft waiting back at the office. Does it really work that way?**

Yes. The feature is Binti Form and Case Note Completion, which is powered by Claude. According to Anthropic's case study on Binti, a child welfare technology company, social workers can record family meetings or upload handwritten notes and receive AI-drafted documentation ready for review. They can upload recordings immediately after home visits, even from their cars, and return to the office with drafts already prepared. The case study says this reduces report writing time from 3-4 hours to under 2 hours.